A manufacturer's head of IT wants analysts to build dashboards with Claude, sales to build presentations, and the UX group to lay out screens, without every department getting every option. So far he has relied on a written policy.

On Claude Enterprise plans, custom roles enforce this. Templates are the starting points users pick when they create an artifact, and each template has its own capability. He can grant Data to the analysts' role, Slides to the sales role, and Design to the UX role. Each feature must be on at the organization level before roles can control it.

Standalone Claude Design at claude.ai/design has a separate capability, Claude Design [standalone], distinct from the Design template. If the UX group needs both, their role needs both capabilities.